**Paying less for repeated content without setup**

Agents often send the same content again, such as a system prompt and context shared across requests. With the Claude Agent SDK, in TypeScript or Python, there is no caching code to write for this: the SDK reduces the cost of repeated content on its own. Tokens read from an existing cache entry are charged at a reduced rate, while tokens that create an entry are charged at a higher rate than standard input. The mechanism behind this is prompt caching, which the SDK uses automatically.